**My parser reads `connection_type` from every SSO connection event, and it comes up empty on deactivations and deletions. Bug?**

That's expected. In the Claude Compliance API (`GET /v1/compliance/activities`), three activities concern a specific SSO connection: `org_sso_connection_activated`, `org_sso_connection_deactivated` and `org_sso_connection_deleted`. All three have `connection_id`, an optional, nullable string identifying the connection. Only `org_sso_connection_activated` has `connection_type`, with values such as "OktaSAML" or "GenericOIDC", and even there it is optional and may be null. To label a deactivation or deletion with its type, match its `connection_id` against an activation event for the same connection, where both fields are present.